**Control of the authorization endpoint and login page**

The authorization endpoint and login page used in sign-up with Claude from a connector (beta) must be under the developer's control. Where they run is a separate matter, since a vendor is allowed to host them as long as the developer keeps that control. A related prerequisite concerns the homepage, which has to sit on a domain the developer can prove they control.